An 80K-token prompt, as counted on Claude Haiku 4.5, looks safely short. About 30% more tokens under the newer tokenizer turns it into roughly 104K, which is past the 100K line where the price changes. At or below that line the rates are $0.10 / $0.50 per million tokens (MTok) for input and output, and beyond it they are $0.50 / $2.50, a fivefold jump. The model with this tokenizer and this length-based pricing is Claude Haiku 5.5.